**MeisterTask MCP server: meeting notes and documentation**

The MeisterTask MCP server connects a MeisterTask workspace to an AI assistant, and its listing in the Claude marketplace describes two abilities that involve MeisterTask Notes. An authorized assistant can capture meeting notes as Notes, automatically turning the action items into assigned tasks. It can also read and edit Notes, which the listing presents as a way to keep a team's documentation up to date as work progresses.